# The `context_management` parameter

`context_management` is an optional Claude API body parameter, of type `BetaContextManagementConfig` or null, that controls how Claude manages context across multiple requests. One thing it governs is whether function results are cleared. The beta `POST /v1/messages/count_tokens` endpoint lists it among its parameters. It comes with one restriction: it cannot be combined with `compaction`, the parameter that asks `POST /v1/messages` to summarize a conversation.